**Resumable Messages and the cost of a turn**

Resumable Messages, in beta on the Claude API, continue a paused assistant turn through resuming requests, meaning requests that send back a resumption token. Every resuming request counts the turn's earlier output as input. That input adds to what the turn costs, so a turn that resumes several times counts its first output as input in each of those requests. Account for this when setting a budget for the turn.